**Troubleshooting: a Messages API search benchmark scores low and nothing crashed**

*Symptom.* A full run of an agentic search benchmark such as DeepSearchQA, built on the Anthropic Python SDK with server tools (`web_search`, `web_fetch`, `code_execution`), finishes without exceptions, but the score is lower than expected.

*Possible cause.* The server tools may have been throttled silently. Server tools are tools that the API runs itself during a call, and their rate limits are counted separately from model token limits. Exhausting them produces no API error. A `too_many_requests` error is placed inside the response as a tool-result error, and in the Claude Cookbook's harness, which runs `claude-sonnet-5-5`, Claude usually retries within the sandbox.

*How to check.* Read the per-question transcript, the turn-by-turn record that the harness keeps under `result["transcript"]`:

```python
for line in result["transcript"]:
    print(line + "\n")
```

Code-execution cells that print `rate_limit_error` or `too_many_requests` are the sign of throttling.

*Why SDK retries don't catch it.* The Python SDK retries by itself on connection errors and on 408, 409, 429 and ≥500 responses. It backs off exponentially and respects the `Retry-After` header that the API attaches to rate-limit responses. A call whose tools were throttled came back as HTTP 200, so none of those triggers fire, and raising the client's retry count changes nothing for this problem.

*Fix.* Run fewer questions at the same time. Lower concurrency is the remedy available on the client side. The other route is to ask Anthropic support for higher tool rate limits.